Mei, a backend developer, finds that Claude Code needs her to sign in again. Earlier that morning her administrator mentioned forcing a logout on her account, and she asks whether the two are connected.

They are, if the administrator used Sign Out User from the Claude platform's beta organization Users API:

```
POST /v1/organizations/users/{user_id}/sign_out
```

Besides ending sign-in sessions and removing trusted devices, this endpoint ends the OAuth tokens issued to the member for this organization. Because those tokens are ended, apps such as Claude Code must sign in again. Note the scope: the tokens that end are the ones issued to Mei for the organization in question. Her membership is unaffected, so what she has to do is sign in to Claude Code again.